Halfway through a long migration on Sonnet 5.6, a freelance consultant who watches her token use sees this message in Claude Code and wonders whether she lost something:

```text
This session is on auto, which now autocompacts near 400k tokens instead of 1m to lower the cost of long sessions. To opt out, run /autocompact 1m.
```

The notice means her session is on `auto` at 400K. `auto` is the default auto-compact window, the fill level at which Claude Code compacts the conversation, and Anthropic tunes it per model. On current native 1M models, Sonnet 5 and later among them, it compacts near 400K instead of 1M because earlier compaction makes later requests smaller, so long sessions use fewer tokens. That suits her goal, and `auto` is the recommended setting, so she can carry on. Opting out takes one command, `/autocompact 1m`.